`OutputConfig.Effort.HIGH` has to be requested explicitly on Claude Opus 5.5, Claude Opus 5.6 and Claude Sonnet 5.6, where effort controls thinking depth and defaults to `medium`. Claude Opus 5 differs: its default is already `high`, so a request with no effort value lands there. In the Claude API Java SDK, the constant goes into an `OutputConfig` on the request builder:

```java
import com.anthropic.models.messages.OutputConfig;

.outputConfig(OutputConfig.builder()
    .effort(OutputConfig.Effort.HIGH)
    .build())
```